A zip file, delivered with a summary of what was captured, is what the user receives at the end of Bootstrap Mode. Its contents are built from templates: reference files follow `references/domain-template.md`, SKILL.md follows `references/skill-template.md`, and the notes for the matching SQL dialect are taken from `references/sql-dialects.md`. These files and delivery steps belong to data-context-extractor, a skill in the Data Analyst plugin of Anthropic's anthropics/knowledge-work-plugins repository.